Customer satisfaction (CSAT) scores reflect overall customer happiness with the support process and are often measured through post-interaction surveys. They work as a success criterion for ticket routing, with Claude or without a large language model, because effective routing contributes to higher satisfaction. Aim for CSAT scores of 90 percent or higher. Top performers often achieve satisfaction rates of at least 95 percent.